**Answer first, written as narrative**

An enterprise search reply should start with the answer itself, not with an account of how the search was run. Raw hits are to be turned into narrative rather than listed, and related items that came from different tools, such as an email and a chat thread on one decision, belong together. Claude receives these three instructions from the summarization rules in knowledge-synthesis, a skill of Anthropic's enterprise-search plugin on GitHub (knowledge-work-plugins repository).